# Before and after auto mode: three permission problems in Claude Code

Auto mode replaced per-command approval in Claude Code with a classifier that evaluates each action. Engineers at three companies told Anthropic, for an article dated August 7, 2026, what approvals had been like before it.

## Nuro: a homemade stand-in

**Before.** Engineers hated babysitting approval prompts, yet from a company security and legal standpoint, skipping permissions outright was too dangerous to sanction. Staff software engineer Kai Zhou began prototyping a hook that passed each pending action to a small model. It auto-approved the routine 90 percent of the time and sent anything sensitive to Slack, where a human reviewed it.

**After.** Zhou shelved the side project once auto mode shipped.

## Gusto: permission fatigue

**Before.** Martin Emde of the AI Dev Tools team watched permission fatigue slow the team down, and cross-repo work stalled on folder-access approvals. The SMB technology company's move to auto mode started as a proactive security upgrade.

**After.** Cross-repo work runs uninterrupted, and unattended jobs, like compiling daily notes from GitHub, Slack and Jira, run on their own. Emde had started 2,425 Claude Code sessions since December, using auto mode as his daily driver.

## Garner Health: command lists

**Before.** Evan Magnussen, the platform engineering manager, described a tedious cycle of hand-curating lists of approved commands and watching piped commands get rejected.

**After.** He and most colleagues run auto mode in every session. Magnussen said that the standardized software development lifecycle built for Garner's whole engineering organization is really only possible because of auto mode.